A chief technology officer at a logistics firm already pays for several vulnerability scanners. Before her next budget meeting, she asks what an AI model could catch that those tools do not.

Anthropic addressed this in its article of October 6, 2026. It said that models like Claude Mythos help piece together three things: code, configuration and live application behavior. Viewing them together lets organizations catch ordinary single-file bugs and also the cross-system vulnerabilities that appear only when components interact.

As evidence, Anthropic reported on two participants in Project Glasswing, its limited access program for defenders of critical infrastructure. Security teams at Comcast and Booz Allen used Claude Mythos-class models through the program to find, validate and fix vulnerabilities that their existing scanners missed. In Anthropic's account, existing tools can identify single vulnerabilities in a silo, while attacks that link several minor weaknesses are much harder to trace.